**Q: Two identity profiles bound to the same @Claude session, each permitting different GitHub repos. Session gets both sets, right?**

Yes. In @Claude's configuration, repository permissions on an identity profile grant a session the ability to read specific GitHub repos, and optionally to write to them. Those permissions are additive across every bound profile, so the session ends up with the union. If one profile permits repo A and a second profile permits repo B, a session with both profiles bound can access A and B. Neither profile's list replaces the other's. The `config-guide` skill in Anthropic's claude-tag-troubleshoot plugin documents this behavior.